Claude Platform on AWS and Claude Models on Google Cloud (Anthropic managed) both support outcomes in Claude Managed Agents. An outcome pairs a description of the desired result with a rubric, and the agent keeps working until the grader is satisfied or the iterations run out. On these two platforms the feature carries beta status, which matches its status on the Claude API.